**Claude can't find my nonprofit in Candid. Now what?**

*I searched for a group I know exists, using the Candid connector in Claude, and nothing turned up. I thought it covered every charity worldwide equally. Am I doing something wrong?*

Coverage is uneven by country. Candid is most comprehensive for US organizations, particularly IRS-registered 501(c)(3) organizations and US grantmaking foundations. If your group is based outside the US, weaker coverage may be the reason.

When a specific organization doesn't appear, there are three things to try:

- Search by its EIN.
- Use alternate names or acronyms.
- Broaden your search terms.

The Candid connector is in beta and is open to users on all paid Claude plans.